**I regret what I called my Claude Code plugin. It's already published, but can't I just edit `name` in `plugin.json` and push?**

Don't do that. A published plugin's `name` should never change, because each user's install is recorded under the old name. After a rename, people who already installed the plugin lose it. Users install, enable, and configure a plugin by `name@marketplace`, so treat the name as permanent.

If you only want a different label, change `displayName` in `plugin.json`, which is the label users see. For a rename you cannot avoid, a `renames` entry in your marketplace file migrates existing installs so that those users keep the plugin.